**I expected self-hosted Claude Managed Agents to ship an install script. What do I actually run to start the Compose version, and from which folder?**

Docker Compose does the work. Change into the `compose` directory of the extracted release archive, make sure the `.env` file with the stack's secrets sits beside `docker-compose.yml`, and run:

```bash
docker compose up --build -d
```

That one command builds the stack and starts its containers. The first build isn't self-contained: it pulls from Docker Hub, the Alpine package repositories and GitHub releases, so the machine needs network access to all three on first start. Run the command in a terminal whose `ANTHROPIC_*` variables don't point at the self-hosted server, or the server will call itself instead of the Claude API.